**Q: I'm new to the Astravue App in Claude. Which tools handle things like putting someone on a project or leaving a comment on a task?**

Look at the tools whose names begin with `astravue_add_`. The Astravue App's Claude marketplace listing shows four of them. `astravue_add_project_member` adds a member to a project, and `astravue_add_task_comment` adds a comment to a task. The other two are `astravue_add_tag_to_task`, for putting a tag on a task, and `astravue_add_dependency`, for adding a dependency. Creating a tag in the first place has a different tool, `astravue_create_tag`. According to the listing, every request runs with your own Astravue permissions.